The system prompt update sentence is the fallback for keeping users informed with Claude Fable 5.2:

```text
Every few tool calls, give the user a one-line update on where things stand.
```

It takes the place of a harness-appended progress reminder in two cases: the harness cannot add such a reminder, or the platform lacks mid-conversation system messages. On workflow automation tasks in Anthropic's testing, it cut most long silent stretches.